**Requested teams and the `workflows` setting (Claude Managed Agents, beta)**

The `workflows` setting in a `multiagent` block controls dynamic workflows, the runs suited to work with many pieces. When a user asks for a team of helper or specialist agents, the setting stays on, even if the team processes one item at a time:

```python
"workflows": {"type": "enabled"}
```

`{"type": "disabled"}` is for a narrower case, in which a single agent delegates the reading for one question to copies of itself.